The on-call alert for a car-wash chain's complaint-sorting service says only "Claude call failed," so every incident starts with guesswork about which workspace setting broke. The developer wants the alert to name a likely cause.

The Claude API's status code supplies that cause when the trouble involves `anthropic-workspace-id`, the header that tells the API which workspace a request uses:

* **400 `invalid_request_error`:** The header value isn't a valid workspace ID, or a Developer API key scoped to the organization sent no header.
* **404 `not_found_error`:** The named workspace is outside the key's reach. It might not exist, or the key might work only in another workspace.
* **403 `permission_error`:** The key's owner has a role in that workspace that doesn't allow the request.

Putting the status code and the error type in the alert text separates a malformed or absent header from a reach problem or a role problem.